**The shortest path from a Python prompt to printed Claude output**

To see text from `claude-opus-5-6` in a terminal using OpenAI's Python SDK, three steps suffice: build a client aimed at the Claude API, create a chat completion, and read the first choice's message content.

```python
import os
from openai import OpenAI

client = OpenAI(api_key=os.environ.get("ANTHROPIC_API_KEY"),
                base_url="https://api.anthropic.com/v1/")
response = client.chat.completions.create(
    model="claude-opus-5-6",
    messages=[
        {"role": "system", "content": "You are a helpful assistant."},
        {"role": "user", "content": "Who are you?"},
    ],
)
print(response.choices[0].message.content)
```

`ANTHROPIC_API_KEY` holds a Developer API key from the Claude Console. Anthropic's OpenAI SDK compatibility layer is what serves this request.